### `detail: 'full'` in the TypeScript Agent SDK's `getContextUsage()`

`'full'` is the default value of `detail` for `getContextUsage()` in the TypeScript Agent SDK. In this mode Claude Code counts each context category by making token-counting API requests. Those requests don't appear in the message stream, so any cost tracking that reads the stream won't see them. On the Anthropic API, token counting isn't billed. Passing `detail` explicitly requires Agent SDK v0.3.257 or later.

```typescript
// q is the Query object that query() returned
const usage = await q.getContextUsage({ detail: 'full' });
```